**Microsoft Foundry (hosted on Anthropic): adaptive thinking models**

Microsoft Foundry (hosted on Anthropic) makes adaptive thinking available through the Messages API. With this feature, Claude weighs each request and decides whether to reason first and how much. The supported models are Claude Fable 5.2, 5.1 and 5; Claude Mythos 5.2, 5.1 and 5; Claude Opus 5.6, 5.5, 5, 4.8, 4.7 and 4.6; Claude Sonnet 5.6, 5.5, 5 and 4.6; and Claude Haiku 5.5. Claude Models on Google Cloud (Google managed) has the identical list.